Workload Identity Federation (WIF) configuration on the Claude Platform is fully programmatic, a capability Anthropic aims at organizations operating at scale. Admin API endpoints that were new with the June 17, 2026 announcement let an organization create and update three kinds of object: issuers, service accounts and federation rules. A federation rule is what binds an external identity to a service account.